# macOS, Linux and Windows compared: audio setup for the ElevenLabs <> Claude cookbook

Two audio problems in the ElevenLabs <> Claude cookbook (in `third_party/ElevenLabs` of anthropics/claude-cookbooks) have fixes that depend on the operating system. The cookbook is a voice assistant that combines ElevenLabs speech processing with Claude. One problem is missing audio dependencies, meaning PortAudio and FFmpeg. The other is microphone permission, whose symptom is `OSError: [Errno -9999] Unanticipated host error` or a microphone that cannot be accessed.

**macOS**
- Dependencies: `brew install portaudio ffmpeg`
- Microphone: open System Preferences → Security & Privacy → Privacy → Microphone and enable Terminal, or the Python IDE being used.

**Linux**
- Dependencies, on Ubuntu/Debian: `sudo apt-get install portaudio19-dev ffmpeg`
- Microphone: check that the user belongs to the `audio` group. The command below adds the current user, and it must be followed by logging out and back in.

```bash
sudo usermod -a -G audio $USER
```

**Windows**
- Dependencies: install FFmpeg from ffmpeg.org and put it on the system PATH. According to the cookbook, PortAudio typically arrives automatically with the sounddevice package on Windows.
- Microphone: open Settings → Privacy → Microphone and turn on microphone access for Python/Terminal.

The platforms group differently for each problem. For dependencies, macOS and Ubuntu/Debian each need a single package-manager command, while Windows needs a download and a PATH change. For the microphone, macOS and Windows use a privacy settings screen, while Linux relies on group membership.